Three checks guard the start of raw recording for a bot on the Zoom Meeting SDK for Linux, as shown in the Zoom plugin's `meeting-sdk/linux` skill. The controller from `GetMeetingRecordingController()` must exist, `CanStartRawRecording()` must report `SDKERR_SUCCESS`, and `StartRawRecording()` must succeed. Each failure throws its own error, and the whole sequence runs in the `MEETING_STATUS_INMEETING` callback.

```cpp
auto* record_ctrl = meeting_service->GetMeetingRecordingController();
if (!record_ctrl) {
    throw std::runtime_error("recording_controller_unavailable");
}
if (record_ctrl->CanStartRawRecording() != SDKERR_SUCCESS) {
    throw std::runtime_error("raw_recording_not_permitted");
}
SDKError record_err = record_ctrl->StartRawRecording();
if (record_err != SDKERR_SUCCESS) {
    throw std::runtime_error("start_raw_recording_failed");
}
```